Suppose a request built with the `anthropic` Python SDK 1.x receives a header called `X-Trace-Label` from one place and `x-trace-label` from another. Only the later of the two survives, because the SDK compares header names case-insensitively while merging. SDK-generated headers can be replaced in exactly this way. The behavior covers every custom-header route: the `ANTHROPIC_CUSTOM_HEADERS` setting, `with_options(default_headers=...)`, `extra_headers` and `default_headers`.